`webinar:master` is a Zoom classic OAuth scope described as "View and manage sub account's user webinars". In the classic scopes reference of the Zoom plugin for Claude (anthropics/knowledge-work-plugins), its APIs include Create a webinar, Get a webinar, List webinars, Update a webinar, Delete a webinar, Update webinar status and Get webinar's token. The list also has Create a webinar template, List webinar templates, Create webinar's invite links, Get webinar tracking sources and List past webinar instances.